Suppose a team wants Claude to work with its project management tool, its documentation system or its code repository. Each of these can be reached through a server hosted on the internet that exposes tools, prompts and resources to Claude, and so can any other service that is API-enabled. Such an integration point is called a remote MCP server, where MCP is the Model Context Protocol.